Generic answers from an AI tend to come from missing context about the user's work. The remedy for a scientist is to supply their research, their methods and their goals, and to make that information carry over from one session to the next. AI Fluency for Scientists (beta), on Claude Academy, teaches this in its part titled "Give AI the context and goals it needs."